**Worked example: closing out a survey build in the Claude Code Migration Kit**

Suppose that Claude has finished its rounds under `prompts/05-survey-build.md`, the Step 4 prompt in Anthropic's Claude Code Migration Kit. Before starting, the human replaced the prompt's four placeholders: `[build command]`, `[module]` for the target's module granularity, and `[fixer model]` and `[reviewer model]`, both drawn from the Model plan signed off at the feasibility gate.

Fixers were to run on `[fixer model]` and reviewers on `[reviewer model]`. Had either group simply inherited the session's default model, the prompt would count that as a deviation, and Claude would have to log it.

Claude now stops and shows the human how the error count moved from round to round. Using the rounds it has just timed, it ends the report by estimating how long Step 5 (hello world, then smoke) will take, in wall-clock minutes and in active-attention minutes.

It also appends one timestamped line for the step to `migration/cost-log.tsv`. If that file does not exist, Claude creates it with this header:

```
step\ttimestamp\twall_clock_min\ttokens\tsubagents\tmodel
```

The prompt's sample of a valid row is:

```
3	2026-06-11T14:02Z	21	2035336	35	claude-sonnet-4-6
```

Read against the header, that row records step 3, 21 wall-clock minutes, 2035336 tokens, 35 subagents and the model claude-sonnet-4-6. The step number and values will vary from run to run, but the format will not. Fields are plain tab-separated values without `key=` prefixes. Claude enters real values where it has them and writes `unknown` where it does not.